**Google-managed data controls in the beta Claude API: two operations on one path**

The beta Claude API has a pair of endpoints for the data controls that a user profile has for Claude on Google Cloud's Agent Platform. Both use the same path, in which `{user_profile_id}` is a placeholder that identifies the profile. The HTTP method determines which operation runs.

| | Get Google-Managed Data Controls | Update Google-Managed Data Controls |
|---|---|---|
| Method | `GET` | `POST` |
| Path | `/v1/user_profiles/{user_profile_id}/providers/google/data_controls` | `/v1/user_profiles/{user_profile_id}/providers/google/data_controls` |
| Purpose | Retrieves the profile's encryption keys and storage buckets | Turns a control on or off, or changes the key or bucket set for a region |
| Regions | Reports each region's status | Leaves omitted regions as they are |

The `GET` operation is the reading half of the pair. Its response covers the encryption keys and the storage buckets that belong to the profile for Claude on Google Cloud's Agent Platform, and it gives a status for each region.

The `POST` operation is the writing half, and it makes two kinds of change. One is switching a control on or off. The other is changing which key or which bucket is set for a region.

An update is partial. Any control that the request does not mention stays in its existing state, and the same holds for any region that the request leaves out. A caller therefore does not need to restate the whole configuration in order to alter one part of it.